**My plan was to attach the bucket for Sealed Safety Data today and configure transcripts in a follow-up call, but the Admin API answered `transcripts_storage_required`. A colleague also mentioned `storage_profile_mismatch`. What do these codes want?**

The first one rules out the follow-up call. When an attach request for an Enterprise Frontier Safeguards (EFS, in beta) customer-owned bucket fails with `transcripts_storage_required`, you must set `inference_data_privacy.transcripts_storage` in that same request, next to `safeguards_storage`. Use type `external` and the same bucket ID.

`storage_profile_mismatch` is about user profiles. The bucket and the workspace must have the same user profile, or both must have none. The error's `message` says what to do, so follow it. Both codes appear in `error.details.error_code`, and the failed request changes nothing unless the `message` lists changes that were saved.